A missed workout or an assignment that runs long changes what the remaining days of a week can hold. Telling Claude "I skipped the gym" or "the pset took an extra hour" prompts a re-plan of the rest of the week when the Goony plugin is in use, according to Goony's Claude marketplace listing. The same listing says that the question "what should I do now?" gets an answer drawn from the user's real calendar.